An IT support technician is writing his first bot message for Zoom Team Chat and does not know where the title goes and where the rest belongs.

According to the message card reference in the partner-built Zoom plugin (part of Anthropic's knowledge-work-plugins repository), every Zoom Team Chat chatbot message is a JSON object wrapping a `content` object. Inside it, `head` is an optional header: its `text` is the title, and `sub_head` carries a subtitle as an object with its own `text`. The `body` is an array of components, and each component declares its kind in a `type` field. He can leave out `head` when no title is needed.

```javascript
{
  "content": {
    "head": {
      "text": "Title",
      "sub_head": { "text": "Subtitle" }
    },
    "body": [
      { "type": "message", "text": "Content" }
    ]
  }
}
```